**How to tell that a conversation is being cached**

Healthy prompt caching on the Messages API leaves a recognizable pattern over several turns: more tokens are read from the cache each time, and few are written. In one example conversation, the first turn writes 14,050 tokens and reads none, the second reads 14,050 and writes 680, and the third reads 14,730 and writes 300. The written figure is `cache_creation_input_tokens` in the response's `usage` field. The read figure is `cache_read_input_tokens`, and a turn used the cache whenever it is greater than 0.